**What tools does the Inductive Bio MCP server for Claude expose?**

Two tools are named on its Claude marketplace listing: `list_available_models` and `predict_properties`. Inductive Bio builds ADMET prediction models for drug discovery, where ADMET means absorption, distribution, metabolism, excretion, and toxicity. Through this server, users can reach the company's models for the physicochemical properties LogD (lipophilicity) and pKa (acid/base ionization). The listing's complete tool list for the Inductive Bio plugin is:

```
list_available_models
predict_properties
```